An agent that needs the contents of a scanned image, an email, an HTML page, a PDF, or a Word, PowerPoint or Excel file can receive them as plain text, HTML, Markdown or element-level JSON. The Claude marketplace plugin that offers this conversion is Unstructured Transform. Its listing says that roughly 70 further formats are also handled and that an agent can act on the output immediately.